After a contract-review product started trying Claude Mythos Preview, its usage report showed noticeably larger input sizes for the very same lease agreements. The developer searched for a bug that might be duplicating text and found none.

The explanation is the tokenizer, which encodes text into tokens, the smallest units that a language model processes. Claude Mythos Preview, along with Claude 4.7 and later models, uses a newer tokenizer. For identical text it yields approximately 30 percent more tokens than earlier Claude models, on which one token represents approximately 3.5 English characters. A lease that came to 10,000 tokens on an earlier model would come to roughly 13,000 under the newer tokenizer.

Both figures are approximations, and characters per token also vary by language. For exact numbers, the developer uses token counting with the model the product will run on.